The Claude bash tool pairs well with the text editor tool, another tool for Claude that views and modifies text files. The two split the work: Claude edits a file with the text editor tool, then uses the bash tool to request the command that runs the file. The developer's application executes that command in its bash session and returns the output in a `tool_result` block.